`sts.<region>.amazonaws.com` is the hostname that Claude apps gateway's private subnets must be able to reach once `assume_role` is set on an Amazon Bedrock upstream, a setting that needs Claude Code v2.1.281 or later. The gateway contacts STS at request time to assume the role that signs a developer's requests. Either a NAT gateway or an STS interface VPC endpoint answering for that hostname supplies the path. The load is one STS call per hour for each active developer on each gateway replica.